How does the Claude API decide that a request counts as coming from a browser? It goes by a header that browsers add and that server-side HTTP clients normally omit. Only requests carrying it must include `anthropic-dangerous-direct-browser-access: true`, and only those requests are subject to the block from settings such as legacy zero data retention (Legacy ZDR) and HIPAA readiness. That header is `Origin`.